"A complete guide to building skills for Claude" is a downloadable guide that Anthropic published on January 29, 2026. Skills are a way to teach Claude a workflow once and have it applied consistently, and the guide covers how to build, test and distribute them. Its scope includes skills for standalone workflows and skills for MCP-enhanced integrations. The announcement appeared on claude.com under the product label Claude Code.